A sports-club newsletter app has a rowing club connected on Anthropic's side but an empty row in its own table: the reply carrying the connection ID and tokens vanished in a timeout. The developer plans to simply show the club the approval page again.

Whether that works in Linked billing (Claude Platform OAuth, beta) depends on the scopes, the permissions requested originally.

With `billing:attribution` alone, the plan is right. Send the club to approve again with the same scope, and the code exchange returns the same connection ID and a new access token. Store both.

With `offline_access` as well, which is the scope that yields a refresh token, repeating the same approval returns `invalid_grant` and leaves the connection as it was. Follow the procedure to link a customer again: unlink the club and have it link anew.